**Q: We run a short Claude Agent SDK session every 15 minutes with an API key, always with the same system prompt and context. Why does every run seem to pay full price for input?**

The cache expires between your runs. Cache entries for your own turns have a 5-minute TTL (time to live) by default when you authenticate with an API key or run on Amazon Bedrock, Google Cloud's Agent Platform, Microsoft Foundry, or Claude Platform on AWS. With gaps longer than 5 minutes, the entries are gone when the next session starts, so each new session pays full input price.

Setting the `ENABLE_PROMPT_CACHING_1H` environment variable requests a 1-hour TTL, which outlasts a 15-minute gap. Those writes are billed at a higher rate than 5-minute writes.